**First day with Claude Managed Agents. What's the order of calls, and what links them together?**

CreateAgent comes first (`client.beta.agents.create` in the Python and TypeScript SDKs, which add the `managed-agents-2026-04-01` beta header for you). Its body holds the configuration as top-level fields: `model`, `system`, `tools`, `mcp_servers` and `skills`.

```json
{ "name": "Release notes writer", "model": "claude-opus-5-6", "system": "Summarize merged changes." }
```

CreateSession (`client.beta.sessions.create`) then points at that agent. Two fields are required, `agent` and `environment_id`:

```json
{ "agent": "agent_abc123", "environment_id": "env_abc123" }
```

The agent ID is the link between the two calls. The model, prompt and tools live on the agent. A session changes them only through the `agent_with_overrides` form of its `agent` field.